An engineer on a Model Context Protocol project call must not share when their company plans to introduce a particular product, how it will be designed, produced, distributed or marketed, or which territories or customers it is proposed for. Confidential or sensitive business strategy stays out too, and seeming to discuss these things is equally prohibited. This restriction on project-related and sponsored meetings, calls and forums is part of the MCP Antitrust Policy.